A real-estate startup is wiring its listing-description generator, hosted on a kubeadm cluster, to the Claude API. The engineer wants Anthropic to accept only tokens that were issued for Anthropic, and to refuse the general-purpose ones that every pod carries.

In Workload Identity Federation (WIF), the federation rule controls which Kubernetes tokens can be exchanged for Anthropic access tokens. The rule should always require `audience`, and the pod's `serviceAccountToken` projection should set the same value. Anthropic then rejects default-audience tokens. The projection in the pod spec:

```yaml
- serviceAccountToken:
    audience: https://api.anthropic.com
    expirationSeconds: 600
    path: token
```

The rule's `match` block:

```json
"match": {
  "subject_prefix": "system:serviceaccount:listings:describer",
  "audience": "https://api.anthropic.com"
}
```

A token from this projection carries `aud: ["https://api.anthropic.com"]`, which satisfies the matcher. Omitting `audience` from the rule would let the cluster's default-audience tokens match as well.